**A conversation about blocking one MCP tool**

Two engineers maintain an agent in Claude Managed Agents (beta) that uses a GitHub Model Context Protocol (MCP) server. The agent is defined with the Terraform provider.

**Ines:** The agent uses most of this server's tools, but I want `delete_repository` gone. Do I have to list everything else?

**Tomas:** No. Omit `default_config` from the `mcp_toolset` and disable that one tool in `configs`. The rest remain enabled. In JSON it looks like this:

```json
{
  "type": "mcp_toolset",
  "mcp_server_name": "github",
  "configs": [{ "name": "delete_repository", "enabled": false }]
}
```

**Ines:** And in our Terraform files?

**Tomas:** The toolset belongs in the `tools` argument of the `anthropic_beta_agent` resource, with the same `configs` entry written in HCL under an `mcp_toolset` key.

**Ines:** What if the server operator ships a new tool next month?

**Tomas:** It would be on, because tools that the server exposes are enabled by default and we blocked only one name. To keep additions off until we review them, we need the opposite setup, with the default disabled and tools enabled by name:

```hcl
tools = [
  {
    mcp_toolset = {
      mcp_server_name = "github"
      default_config  = { enabled = false }
      configs = [
        { name = "get_issue", enabled = true },
        { name = "add_issue_comment", enabled = true },
      ]
    }
  },
]
```

**Ines:** That means a longer list for us, since we use many tools.

**Tomas:** It does. The pattern is meant for two situations: a server with many tools where the agent needs only a few, and wanting a review before newly added tools turn on. The second one applies to us.

**Ines:** Then we set `default_config` to `{ enabled = false }` and write out the list.